**The `grep` check in Claude Code's two-config-files message**

On platforms other than Windows, the `Two Claude Code config files exist` message supplies a `grep` command for finding which file holds your setup. Run it in your shell as the message gives it, for example:

```text
grep -c -E '"(hasCompletedOnboarding|mcpServers)"' "/home/you/.claude/.config.json" "/home/you/.claude.json"
```

The file with the higher count is usually yours, and the command prints nothing else from the files. On Windows the message omits the command. Open both files there and see which contains `hasCompletedOnboarding` or `mcpServers`.